# Design note: one receive loop for each response in `ClaudeSDKClient`

A chat application built on the Python Agent SDK keeps a single `ClaudeSDKClient` open for the length of a conversation. The design rests on one property of `receive_response()`: it yields messages until and including a `ResultMessage`, the message that ends a response, and then stops. The application therefore runs one such loop for every `client.query()` call.

**Ordinary turns.** All queries go through the same `async with ClaudeSDKClient() as client:` block, so the session keeps its context. A person can ask "What's the capital of France?" and later "What are some famous landmarks there?" without naming the city again.

**Turns with assembled input.** A prompt does not have to be a string. `client.query()` also accepts an async iterable of user message dicts, such as an async generator, which lets the application build the prompt at send time or attach content blocks such as images. One helper covers both kinds of input, provided that the iterable puts everything Claude should read into one message:

```python
async def run_turn(client, prompt):
    # prompt: a string, or an async iterable of user message dicts
    await client.query(prompt)
    async for message in client.receive_response():
        print(message)
```

**Cancelled turns.** A stop button maps to `await client.interrupt()`. That call signals the task to stop and leaves the message buffer uncleared, so the messages that the task already produced, its `ResultMessage` among them, stay in the stream. If the application has not yet read them, it must drain them with `receive_response()` before it reads the reply to a new query. An application that calls `run_turn()` straight after the interrupt, with no drain in between, would display the cancelled task's messages in place of the new reply.